**Which computer use identifiers work with Claude Sonnet 5?**

*I have `computer_20251124` in an existing integration and I've also seen something called a toolset. Do I have to switch before using Claude Sonnet 5?*

Claude Sonnet 5 supports the tool version you already have, so that identifier doesn't force a switch. Computer use, the capability in which Claude operates a computer from screen images you send, is available on this model through two identifiers:

- `computer_toolset_20260801`, the toolset
- `computer_20251124`, the tool version

Both are supported on Claude Sonnet 5. Copy the strings exactly, because they differ in form: the toolset has `toolset` in its name and ends in `20260801`, while the tool version ends in `20251124`.